A university's security office is about to begin using Claude for defensive work. Some staff sign in by clicking a link sent to their email, others use text-message codes, and a couple of accounts have only a password. The identity administrator needs to know what to fix first.

Defense Access in Anthropic's Cyber Verification Program sets two stages. From the time of access, every account that can sign in to the Granted Workspace (the workspace the grant covers) or hold credentials for it must have multi-factor authentication enabled, so the password-only accounts come first. By the Cutoff Date of December 15, 2026, all those accounts must use phishing-resistant MFA: a FIDO2/WebAuthn security key, a passkey, or a smartcard/PIV. Text-message codes do not qualify, and email magic-link sign-in must be disabled by the same date.